Teams on Amazon Bedrock, Amazon Bedrock (bedrock-runtime) or Claude Platform on AWS can measure tokens and time for one prompt at each level of Claude's token spend, and the status there is stable. It is equally stable on Microsoft Foundry, the Claude API, and both the Anthropic managed and Google managed versions of Claude Models on Google Cloud. Anthropic calls this practice comparing effort levels and marks it as eligible for ZDR, noting that restrictions apply to Covered Models.